Because you can't move a link after creating it, avoid hopping to another organization in the Verification Portal for Claude Platform when your page offers no **Link account** button. The person to ask is an admin of every organization that the portal links to yours; Anthropic support is the alternative. You'll recognize this case by the text “You have view-only access here”.